Zero search results is not the goal when re-scanning a codebase that was migrated from 0.x to 1.x of the `anthropic` Python SDK. The goal is an explanation for every hit still present. Some are harmless: a module may use `httpx` for work that has nothing to do with the SDK, even though the SDK's HTTP layer moved to the fork `httpx2`. Other acceptable leftovers include `Raw*` names and a model class given to a helper as `output_format=Model`, as in `client.messages.stream(..., output_format=Order)`.